**Q: I just submitted a batch and there's no end time on it. Will that only fill in if everything succeeds?**

No, success is not required. In the Claude API's Message Batches API, the `MessageBatch` object's `ended_at` field holds either an RFC 3339 datetime string or null. It is specified only once processing ends, so having no value on a batch that is still running is expected.

Processing ends when every request in the batch has reached one of four outcomes: succeeded, errored, canceled or expired. A batch with a mix of successes and errors still gets an `ended_at` time. Read the field as the moment processing finished, and use `request_counts`, the object's tally of requests by status, to see how the requests turned out.